Renaming the environment variable of a vault credential forces a replacement in the Anthropic Terraform provider. The name is fixed once the credential exists, so a different value leads Terraform to destroy the `anthropic_beta_vault_credential` resource and create a new one instead of updating it in place. The argument that holds this name is `secret_name`, found under `environment_variable` in the resource's `auth` attribute.

```terraform
environment_variable = {
  secret_name = "EXAMPLE_SECRET"
}
```